A user who asks for a general code review, or for an audit without asking for a TestDino one, should receive an ordinary review in the chat. The TestDino audit flow, which fetches context from the TestDino MCP server and submits a scored report, stays unused in that case. This instruction to Claude comes from `testdino-audit`, the TestDino plugin's audit skill, which repeats it among its important points: "keep generic reviews as normal chat reviews".